Marc Benioff, Chair and CEO of Salesforce, is quoted in Anthropic's Salesforce case study, originally published Oct 26 2026. He said: "By fusing Claude's extraordinary reasoning with the trusted data, workflows, and governance every enterprise runs on, we're delivering a dynamic interface that thinks, reasons, and acts. This is how every business will run."